# Troubleshooting: the git status snapshot is missing in Claude Code

**Symptom.** `includeGitInstructions` is `true`, yet the Claude Code session started without the git status snapshot. That snapshot is read at the start of a conversation and covers the current branch, the main branch, the git `user.name` value, `git status` output and recent commits. It is one of two pieces of git context that Claude Code provides. The other is the built-in commit and pull request guidance in the Bash tool's description.

**Check 1: Is this a cloud session?** The snapshot is never part of a cloud session, whatever the setting says.

**Check 2: Did a `-p` run replace the system prompt?** In non-interactive mode, each of these counts as a replacement and drops the snapshot:

- passing `--system-prompt`
- passing `--system-prompt-file`
- running a custom agent that has its own prompt, chosen with `--agent` or the `agent` setting

The fix, outside bare mode, is to run with no custom agent and to supply your instructions through `--append-system-prompt`, which adds to the prompt instead of replacing it. Look in your settings files for an `agent` key as well as on the command line for the flag.

**Check 3: Is this an Agent SDK session?** Three configurations start without the snapshot there: a custom system prompt, a custom main-thread agent, and no system prompt at all. The last case is easy to miss, because the SDK falls back to its minimal default prompt when you set nothing. Outside bare mode, the fix is to use the `claude_code` preset and leave a custom `agent` unset.